Fix the process, or loop, that produced the code rather than the code itself: this is the central idea behind Anthropic's six-step method for porting large codebases to a new language with AI agents. Anthropic drew the method from lessons of its own migration projects. It described the steps on July 16, 2026, in a Claude Code guide titled "How Anthropic runs large-scale code migrations with Claude Code."